If the Claude Console never completes a new workspace, or won't let you pick your bucket or the **Enterprise Frontier Safeguards** card, get in touch with your Anthropic account team. If creation succeeds and you want your own key, create and register it, attach it (permanently) on the workspace's Data retention page in the Claude Console, and move on to checking your setup. These steps close the Legacy Zero Data Retention (ZDR) path for the beta on Claude Platform on AWS.